A support engineer remembers that a teammate archived an old credential last month, yet it is missing from the vault listing that her Terraform configuration produces. That is the default behavior of `anthropic_beta_vault_credentials`, the data source in the Anthropic Terraform provider (public beta) that lists a vault's credentials. Its optional Boolean argument `include_archived` controls whether archived credentials appear in the results, and it defaults to `false`, so they are left out unless she asks for them. Setting it to `true` brings them into the `items` list, where `archived_at` shows when each one was archived and is null for those that aren't.

```hcl
variable "vault_id" {
  type = string
}

data "anthropic_beta_vault_credentials" "with_archived" {
  vault_id         = var.vault_id
  include_archived = true
}
```